Digging an agent's words out of nested event data has turned into a screenful of shell code at a comic-book publisher, where a developer is trying a caption-writing agent. She wants each event flat, with a few predictable fields.

Two `ant` CLI flags reshape a Managed Agents session's events as they stream. `--transform` takes a GJSON path that builds a small object, and `--format jsonl` prints each object on one line:

```sh
ant beta:sessions:events stream --session-id "$SID" \
  --transform '{type,text:content.#(type=="text").text,err:error.message}' --format jsonl
```

The object has `type`, then `text` taken from the content entry whose type is `"text"`, then `err` taken from `error.message`. With one line in `$event`, `jq` reads each field:

```sh
jq -r .type <<<"$event"
jq -r '.text // empty' <<<"$event"
jq -r '.err // "unknown"' <<<"$event"
```

The interactive loop that combines these pieces needs `ant` 2.14.1 or later and `jq`.